During a product launch week, a sales channel in Slack fills with chatter, and a regional manager realizes that Claude, which used to jump in on pricing questions, hasn't said anything for a long stretch. Nobody changed a setting and no notice appeared. This is expected behavior for Claude Tag, which is Claude working in Slack on Team and Enterprise plans. When a lot of messages pile up in a channel since Claude Tag last posted there, it stops reading that channel, and its unprompted replies stop with it. Claude Tag doesn't announce that this has happened. The remedy is for anyone there to mention @Claude, which starts it reading the channel again. Unprompted top-level replies remain occasional even then, coming only when Claude Tag judges it can answer the question or pick up the task.